**Looking for the flag that enables fetch filtering**

*I've searched for something like an on switch for dynamic filtering in Claude's web fetch tool and come up empty. What am I missing?*

The tool version is the switch. Dynamic filtering, where Claude runs code to trim fetched content before it enters context, comes with `web_fetch_20260209` and every later version. In a Python SDK Messages API call:

```python
tools=[{"type": "web_fetch_20260318", "name": "web_fetch"}]
```

That single entry is enough. Filtering runs on the code execution tool, and the API enables it for the request automatically, so you don't list it in `tools`. You need a Claude 4.6 or later model, such as `claude-opus-5-6`, or Claude Mythos Preview. On Microsoft Foundry, deployments hosted on Azure support only `web_fetch_20250910`, which has no filtering.